**Code review: an order-report agent that fills its context**

*Change under review.* A Claude API agent builds a weekly report by calling an order-lookup tool once per customer, using standard tool use. The author notes that runs are slow and consume many tokens.

**Comment 1: the cost comes from the call pattern.** In standard tool use, Claude calls a tool, receives the result in its context, reasons about it and only then makes the next call. Even a short chain such as reading a profile, looking up orders and checking inventory takes three round trips. Each one adds latency and tokens. This agent repeats the pattern for every customer, and the report uses only a total from each result.

**Comment 2: this matches the case for programmatic tool calling (PTC).** PTC has Claude write a script that calls the tools. It suits work with many sequential calls, or with large intermediate results that ought to be filtered before they enter the context window. Both conditions hold here.

**Comment 3: on the author's question of whether our own tool still runs.** It does. When the script calls a tool, the code execution container pauses while the call is executed, whether client-side or server-side. The result then goes back to the running code and stays out of Claude's context.

**Comment 4: expected effect.** The script can loop over customers, filter the orders and branch on what it finds. Claude receives only the final output, so token cost tracks the size of that output and not the volume of raw orders.

*Verdict.* Changes requested: move the lookups to PTC.